**`gaps` and left-out folders in the migration status file**

`gaps` is an entry in the status file for Claude Desktop's migration from a cloud provider to Claude Enterprise. When the migration leaves folders out, `gaps` lists `sessions`, `projects`, or both. Claude also adds a warning to `main.log` containing the words `left one or more folders unconnected`, which gives a count of the folders without their names. Releases before Claude Desktop 7.37095.0 wrote neither these entries nor the warning. For a migration that ran on such a release, an empty `gaps` isn't evidence that every folder arrived.